Claude Managed Agents for Amazon Bedrock takes on two pieces of work that long-running agents normally require. According to Anthropic, running an agent for hours usually means building an environment to run it and a way to save its progress. In this offering, which was in public preview when announced at AWS re:Invent, AWS operates the service that handles both of those needs.